**Q: So the build-connector skill has Claude write custom code against my tool's REST API?**

No. The build-connector skill in Anthropic's Small Business plugin rules out hand-written API code: when something is built, the build is the Zapier connection. Building is also not the first step. The skill tells Claude to look for an existing option in a set order: the Claude connector directory and MCP registry first, then Zapier, then scheduled exports. Claude reports the finding and only then builds. Starting a Zapier connection immediately counts as a mistake too, and custom REST code as a worse one. The skill's reason is that an hour spent building something that already existed is an hour the owner paid for nothing.